The `critic` in the GL Reconciler managed-agent template, part of Anthropic's anthropics/financial-services repository, independently re-verifies each break (a mismatch between general ledger and subledger) against trusted sources. Its check comes before the orchestrator hands the set of breaks to the `resolver`, the tier that writes the exception report.